**Auditing an agent's tool behavior before Claude Sonnet 5.6**

Four questions sort out the tool work for an agent leaving any earlier model for Claude Sonnet 5.6. Does it clear tool results? Then it needs testing. Does the API turn down one of its MCP servers? That server gets a new name. Is it running an earlier version of the computer use tool? The computer use toolset is the replacement. Does it take tools away in the middle of a conversation? The mechanism for that is `tool_removal` blocks.